How many settings must a script change to release a workspace from its own bucket? It depends on where the bucket is named. In the Enterprise Frontier Safeguards (EFS) beta, the bucket may appear in one storage field or in two, and each appearance has to be replaced with `{"type": "internal"}`. Two separate Admin API calls aren't needed, because one workspace update can change both. The fields are `safeguards_storage` and `transcripts_storage`, and they sit inside the workspace's `inference_data_privacy`.